**Q: Do my output controls, like stop strings and a JSON format, also constrain what Claude writes while it reasons?**

Neither one reaches into thinking in the Claude API.

`stop_sequences` are matched only outside thinking. If one of your sequences is `###` and Claude writes `###` while it thinks, the response carries on.

`output_config.format` works with thinking as well. The text block contains the JSON and nothing else, so thinking is the place where Claude works out the answer. You can therefore keep both fields in a request that uses thinking: they shape the visible answer, and the reasoning isn't cut short by a stop string.